While checking what a campsite-availability function adds to each request, the developer of a campground reservation system sees the word "retired" beside the model in use and concludes that it has vanished everywhere.

In the Claude API's tool use pricing table, which lists the system prompt tokens each model needs for tool use, a retired model may still be available on other cloud platforms. The label names the exception for each one. Claude Opus 4 and Claude Sonnet 4 are retired except on Claude Models on Google Cloud (Google managed). Claude Opus 4.1 has that same exception plus Bedrock. Claude Sonnet 4.5 is retired except on Amazon Bedrock (bedrock-runtime). The developer should match the system's model and cloud platform against these exceptions, then consult Anthropic's Model deprecations page for more detail before deciding whether to migrate.